Setup is finished at a solar panel monitoring startup: the assistant is defined, and so is the place where it runs. What the developer lacks is the call that joins the two and gets a job going.

In Claude Managed Agents that call creates a session. The Go method `client.Beta.Sessions.New` takes `anthropic.BetaSessionNewParams`, where `Agent` names the existing agent and `EnvironmentID` names the existing environment. This version also sets a `Title` and enables async tools through `AsyncTools`:

```go
session, err := client.Beta.Sessions.New(ctx, anthropic.BetaSessionNewParams{
    Agent: anthropic.BetaSessionNewParamsAgentUnion{
        OfBetaManagedAgentsAgent: &anthropic.BetaManagedAgentsAgentParams{
            ID:      agent.ID,
            Version: anthropic.Int(agent.Version),
        },
    },
    EnvironmentID: environment.ID,
    Title:         anthropic.String("Inverter alert fix"),
    AsyncTools: anthropic.BetaManagedAgentsSessionAsyncToolsParamsUnion{
        OfEnabled: &anthropic.BetaManagedAgentsSessionAsyncToolsEnabledParams{},
    },
})
if err != nil {
    panic(err)
}
```

Go SDK 2.16.0 and earlier name the agent variant `OfBetaManagedAgentsAgents`.